The assistant-ui Managed Agents quickstart (`managed-agents/assistant-ui` in Anthropic's claude-quickstarts repository) requires one credential, Anthropic auth. Start the development server with:

```
npm run dev
```

Then open `localhost:3000`, drag the bundled file `sample_data/sales.csv` into the chat, and ask a question about it. The spreadsheet analyst proposes shell commands as it works, and the user approves each one inline in the chat before it runs.